`turn.py` holds the Messages API turn helpers of `commerce_common`, the shared package in anthropics/commerce-agents. Among them are history compaction (for earlier models), eager tool dispatch, tool-result blocks, usage, the model-call log record and the stop reasons that end a turn. `StreamedRound` emits a round's `ui_partial` frames while the round streams and gives an error result for unparsed input. `round_closes_turn` applies to earlier models, where a round made up of rendered components and the chips ends the turn.